The partner list for Claude OpenTelemetry tracing holds 19 platforms that Anthropic names as destinations for traces from the Claude API and the Anthropic SDK: Amazon CloudWatch Omni, Arize AI, Braintrust, Databricks, Datadog, Dynatrace, Elastic, Grafana Cloud, Honeycomb, Langfuse, LangSmith, Mixpanel, New Relic, PostHog, Pydantic Logfire, Raindrop, Sentry, Snowflake, and Splunk. The list is not exclusive, because any other platform that accepts the OpenTelemetry Protocol (OTLP) can also receive the traces.